**How a streamed Messages API response is structured**

Streaming means that Claude's reply arrives as a series of events instead of one finished object. This passage follows the Claude documentation as it was summarized in the evaluation log of the Claude Cookbook guide "Retrieval augmented generation", published July 2, 2024.

The events came in this order:

1. A `message_start` event opened the stream.
2. Content blocks followed, and each block had its own start, delta and stop events.
3. `message_delta` events came after the content blocks.
4. A `message_stop` event closed the stream.

Ping events were not tied to any position in that sequence. They could be dispersed throughout the stream, so a client had to be ready to see one between any of the other events.

A delta is a partial, incremental update to the block that it belongs to. Two types existed. A text delta carried a `text` field with an update to text content. An input JSON delta carried a `partial_json` field with an update to JSON input. Neither type held the finished content, so the client accumulated the partial JSON strings of a tool use block and parsed them after the `content_block_stop` event.

A tool use block could still be incomplete at the end of a response for a separate reason: Claude had reached the `max_tokens` limit before finishing it. The remedy in that case was to send the request again with a higher `max_tokens` value.